**What to type where the old code said `bedrock`**

A chess-coaching app signs its own HTTP requests to AWS, and its configuration has a service name of `bedrock` left from an earlier Amazon Bedrock integration. The developer, now pointing it at Claude Platform on AWS, needs the replacement value and the prefix for the role's permissions.

One string serves both purposes: `aws-external-anthropic`. It is the SigV4 service name used when signing requests, and it is the IAM action namespace, with actions written `aws-external-anthropic:<Action>`. Standard IAM policy syntax then grants or denies particular API actions on particular workspaces, as in this statement:

```json
{
  "Effect": "Allow",
  "Action": "aws-external-anthropic:CreateInference",
  "Resource": "arn:aws:aws-external-anthropic:*:*:workspace/*"
}
```

The role additionally needs `sts:GetWebIdentityToken` and `sts:TagGetWebIdentityToken`, two AWS STS actions outside that namespace.